Orange, a manga startup that delivers English-translated digital manga, used Claude to cut the generation time for each volume. According to Anthropic's case study, generation had taken over 10 hours per manga volume and was reduced to under 2 hours. Orange is a small Asia Pacific company in the entertainment industry and uses the Claude Platform.